**Inference hooks in one paragraph**

Inference hooks, available only to Claude Enterprise organizations, place a checkpoint in front of Claude. The organization selects an AI security server and decides what gets sent to it, which by default means prompts and tool calls. Each item waits until that server answers with a verdict of allow or deny, and only then does Claude process it. A beta extension widens the coverage to uploaded files, along with the Microsoft Purview sensitivity labels (MIP labels) those files carry.